**Q: How do I sign my connector up so Claude recommends it during chats?**

There is nothing separate to sign up for. The feature is called Suggested Connectors, and it lets Claude recommend a connector in-chat when that connector is relevant to the task the user is working on. Every connector listed in Anthropic's directory is eligible automatically, without an opt-in step.

So what matters is whether your MCP server has a directory listing. If users add it by entering its URL, it is a custom connector, and Claude never suggests custom connectors.